**What information describes a Claude Skill?**

*I keep seeing things like "xlsx" and "latest" in examples and don't really know what's an ID, what's a label, and so on. Could someone spell out the fields?*

Five pieces of metadata describe each Skill, a beta feature of the Claude API, per the Claude Cookbook Skills tutorial of October 14, 2025:

- `skill_id` is the unique identifier, for example "xlsx" or "pptx".
- `version` holds either a version number or "latest".
- `name` is the human-readable name.
- `description` says what the skill does.
- `directory` is the skill's folder structure.

In your examples, "xlsx" is a `skill_id` and "latest" is a `version`. Both appear in the entry you place in a request's `container`:

```python
{"type": "anthropic", "skill_id": "xlsx", "version": "latest"}
```